The text editor tool and the bash tool on Claude Platform are both client-executed, meaning the developer's application carries out the file operations and commands that Claude requests. As a result, the application determines which files and which commands the agent can reach. When a coding agent built on these two tools works with untrusted code, Anthropic advises adding two safeguards: a constrained working directory and a command allowlist.